In interviews, gym members told Devon that they book classes a week ahead. His usage notes show most of them booking the same morning. He worries that a summary will repeat what people said and lose what they did.

The synthesize-research skill, in the product-management plugin of Anthropic's anthropics/knowledge-work-plugins repository, keeps the two apart. It tells Claude to extract six things from each research source:

- Key observations: what users said, did or experienced.
- Quotes: verbatim statements that illustrate important points.
- Behaviors: what users actually did versus what they said they do.
- Pain points: frustrations, workarounds and unmet needs.
- Positive signals: what works well and moments of delight.
- Context: user segment, use case and experience level.

Devon's mismatch falls under behaviors, while the members' own words are kept verbatim as quotes.